To keep the key inventory short, a developer at a bicycle manufacturer plans to reuse the key that was created along with the storage bucket for encrypting a workspace's data too. The workspace serves a parts-lookup assistant on Claude Models on Google Cloud (Anthropic managed).

Enterprise Frontier Safeguards (EFS), a beta feature, supports a customer-managed key, but it should be a different key from the bucket's own. The sequence is:

1. Create a customer-managed key in Google Cloud KMS.
2. Register it with Anthropic under **Encryption keys** on the Claude Console's Data retention page.
3. Later, while turning on EFS for the workspace, select it under **Encryption key**.

The last step is permanent once saved, so the developer should read the limitations of customer-managed keys before saving or creating the workspace. Customer-managed keys must also be turned on for the organization.